**Paging through beta files in Java after 2026-08-27**

Manual pagination of beta file lists in the Anthropic Java SDK used to rely on `beforeId()` and `afterId()`, with `hasMore()`, `firstId()` and `lastId()` available on the page and on the response. Release 2.59.0 (2026-08-27) replaced them. `FileListParams` switched to `page()` and `ids()`, and results arrived as a `FileListPage` over a `FileListPageResponse` offering `data()` and `nextPage()`. The release left `autoPager()` as it was. The call that changed is `client.beta().files().list()`.

```java
// FileListParams before 2.59.0: beforeId(), afterId()
// FileListParams in 2.59.0:     page(), ids()
client.beta().files().list();
```